The TLS certificates for the Claude API, Claude Console, and claude.ai are changing to P-384 keys, as announced on December 18, 2026. Most clients need no changes. A client or proxy that uses TLS 1.2 without P-384 should enable TLS 1.3, which is the recommended option, or enable P-384 now. Anyone who pins these certificates should check their pins. The Claude API will require TLS 1.3 in the future.